# FAQ: limiting where a vaulted API key goes in Claude Managed Agents

Claude Managed Agents stores secrets in vaults. For an `environment_variable` credential, the sandbox holds an opaque placeholder, and Anthropic substitutes the real value as a request leaves the sandbox (egress). This credential type is not supported with self-hosted sandboxes.

**What does a tightly scoped credential look like?**

This `auth` block lets the sandbox use a Notion key only for Notion's API and only in request headers:

```json
"auth": {
  "type": "environment_variable",
  "secret_name": "NOTION_API_KEY",
  "secret_value": "ntn_your-secret-here",
  "networking": { "type": "limited", "allowed_hosts": ["api.notion.com"] },
  "injection_location": { "header": true, "body": false }
}
```

**Do `networking` and `injection_location` overlap?**

No, the two controls are independent. `networking.allowed_hosts` picks the hosts that a substituted request can target. `injection_location`, shaped `{header: bool, body: bool}`, picks the parts of the request that receive the secret.

**Can one allowed host get body injection while another gets headers only?**

Not within one credential. Its `injection_location` applies across every host in the list.

**When is `{"type": "unrestricted"}` appropriate?**

It is meant for cases where the domains cannot be enumerated in advance. Otherwise `limited` is strongly recommended, because it keeps the key from ever being sent to an unauthorized host.

**Once `api.notion.com` is in the credential, can the agent reach it?**

Not on that basis alone. The credential's list says which requests use the secret, and it grants no network access. The environment must also permit the domain, either with `unrestricted` networking or by naming the host in its own `allowed_hosts`. When either layer lacks the domain, the secret-substituted request fails.